**Q: My build broke after an upgrade: TypeScript can't find `SendFeedbackInput` or `SendFeedbackOutput` in the Claude Agent SDK. Were they renamed or moved to another import path?**

They were removed. Version 0.3.347 of the Claude Agent SDK for TypeScript dropped both the `SendFeedbackInput` and `SendFeedbackOutput` types, because the `SendFeedback` tool that they described is gone.

To fix the build, delete the imports of those two types along with any code typed against them. Since the tool itself no longer exists, handlers in your app that look for `SendFeedback` tool calls or results can be removed as well.